**Path targets and cases with no plugin found**

The target of `claude plugin eval` can be a path such as `.` or the name of an installed plugin. With a path target, Claude Code may be unable to locate the plugin for a particular case. Such a case runs one arm by default instead of the usual two (one with the plugin and one without). As a result it has no `W/OUT` score, which is the no-plugin score, and no `Δ`, the difference between the two arms.